**Postmortem: the September Claude cost report that lost its final hours**

*Summary.* A monthly report built on the beta Usage and Cost Analytics API from Claude Platform came out low. The job calls `GET /v1/organizations/analytics/cost` and had sent `starting_at=2026-09-01T00:00:00Z` with `ending_at=2026-09-30T23:59:59Z`.

*Cause.* The author assumed that the end time would be rounded up to midnight. The API rounds both ends of a range down. Without `time_bucket_width` (the parameter that splits results into `1m`, `1h`, or `1d` UTC buckets), each end drops to the hour, so `23:59:59` was read as `23:00:00`. Since `ending_at` is exclusive, the last hour of September 30 was left out.

*A first fix that made it worse.* To find the gap, an engineer added `time_bucket_width=1d`. With a bucket width set, the ends round down to a bucket boundary, so the end moved to `2026-09-30T00:00:00Z` and all of September 30 disappeared. Removing `ending_at` wasn't an option either, as it is required whenever `time_bucket_width` is present. Even unbucketed, its default is the earlier of now and 31 days after `starting_at`, which for a 30-day month that has long finished reaches into October.

*Resolution.* A calendar month ends at the first instant of the following month:

```python
import anthropic

client = anthropic.Anthropic()

rows = client.beta.organization.analytics.cost.list(
    starting_at="2026-09-01T00:00:00Z",
    ending_at="2026-10-01T00:00:00Z",
)

for row in rows:
    print(row.cost.amount)
```

This Python SDK call covers September 2026 exactly, and October's request can start at the same `2026-10-01T00:00:00Z` without overlap.

*Follow-up.* Hourly dashboards got the same audit. With `time_bucket_width=1h`, a window from `2026-09-01T10:43:00Z` to `2026-09-01T15:43:00Z` is treated as 10:00 to 15:00 UTC, so the final 43 minutes aren't returned.